For Claude Sonnet 5.5, `max_tokens` is a Messages API limit that thinking and the visible reply share. Thinking is the reasoning the model can do before it answers, and it counts toward the limit even when the thinking content is not returned. Choose a value with room for both parts. The spelling varies by SDK language: Java and PHP use `maxTokens`, while C# and Go use `MaxTokens`.